**Q: My prompt has Claude extract several fields, and one is a free-text sentence. How do I grade that? Exact match fails it constantly, and I'm unsure about partial credit.**

Claude Academy's eval for Meridian, a fictional consultancy, handles this case by grading fields differently. A script checks each of three extracted fields against the expected answer. The project ID and the schedule status must match exactly. The top risk is a sentence, so the script compares it more loosely and allows slight changes in wording. As for partial credit, each report is one task, and a model completes the task only when it gets all three fields right. Two correct fields out of three does not count as a completed task.